Auto is the model picker option for the model router in unified Claude, which is in beta for Enterprise plan organizations. Once an organization turns it on, Auto appears in the model picker for the chosen members and becomes their default. Those members can still choose any other model they have access to.